Before announcing that Claude logins work again, Ibrahim wants evidence. He administers an Enterprise plan for a bank's training department and has just corrected a mismatch between the emails Google Workspace sent through SCIM provisioning and through SAML single sign-on (SSO).

He starts with a sample of provisioned people and confirms that each email in the provisioning log matches the format SSO sends. Next he asks an affected trainer to clear browser cookies for claude.ai and log in via SSO. A working fix lands her directly in the organization's workspace without any error. If her email is updated in SCIM and she still can't log in, Ibrahim checks for rogue free organizations or ghost accounts, which are leftover seats under the wrong email, and has her clear cookies and retry. Admins of Console organizations using SCIM verify in the same way.